The effort parameter on the Claude API controls token usage by trading off response thoroughness against efficiency. On new models it replaces `budget_tokens` as the way to control thinking depth. Effort first launched in beta for Claude Opus 4.5 on November 24, 2025. Since February 5, 2026, it has required no beta header and has also supported Claude Opus 4.6.